**Who decides that the model runs?**

Tomás builds a support agent that should look up an order whenever a customer email arrives. He searches the Model Context Protocol (MCP) for a server-side setting meaning "on this occurrence, run the model and call that tool", and finds none.

The MCP Events Extension (SEP-3415, created 2026-10-05, status Final) delivers the occurrence, but it does not prescribe how events are wired to tools. Events and tools compose at the application layer: an event arrives, the agent reasons about it, and the agent may call tools in response.

Tomás therefore writes that step in his MCP client. The client decides whether to invoke the model for a given event, and the server has no control over that decision. His client can run the model for some emails and skip others.